The dashboard in the developer portal shows how a connector listed in Anthropic's directory is performing. A connector points at an MCP server that its builder implements and hosts so that Claude can reach a product or data. On the dashboard are the server's health, usage by product, usage by tool, and a breakdown of errors. The directory itself is the catalog inside Claude where people find and add plugins and connectors.